Claude Fable 5.1 leans toward saying little while it works through a long tool-calling turn, a single turn in which the model makes many tool calls. Progress updates, the short messages that tell a user what is happening, tend to be scarce. The remedy comes in a fixed order. Begin by taking out any prompt instruction that holds updates back. After that, add an explicit request for updates.